`inference.model_fallback` is an example of a setting that the `gateway` provider doesn't accept in self-hosted Claude Managed Agents. When moving a server from another provider to `gateway`, remove this setting and any others that `gateway` doesn't accept before switching. If they stay in place, the server won't start. The move comes up when turning off streaming, which requires the `gateway` provider.